The `key` and `tls` volumes in the example Kubernetes Deployment for Claude Code's self-hosted Agent Proxy deliver three Secrets to the container. The `key` volume holds the `agent-proxy-key` Secret. The `tls` volume is a projected volume that merges `agent-proxy-ca`, the interception certificate authority, with `agent-proxy-tls`, the TLS files. Both use file mode `0440` and mount read-only.

```yaml
containers:
  - name: agent-proxy
    volumeMounts:
      - name: key
        mountPath: /etc/agent-proxy-key
        readOnly: true
      - name: tls
        mountPath: /etc/agent-proxy-tls
        readOnly: true
volumes:
  - name: key
    secret:
      secretName: agent-proxy-key
      defaultMode: 0440
  - name: tls
    projected:
      defaultMode: 0440
      sources:
        - secret:
            name: agent-proxy-ca
        - secret:
            name: agent-proxy-tls
```